The feature-risk-assessment skill in Anthropic's `product-legal` plugin requires each risk scenario to spell out what would have to happen for things to go wrong. Writing "data breach" is not enough; the skill's model of specificity is "the recommendation algo surfaces a user's sensitive category interest to someone who shouldn't see it because X." Likelihood and severity are each rated Low / Medium / High, and every rating needs a reason attached, so that it is "Not just a vibes rating."